**Tone, context and pace in doc-coauthoring**

The doc-coauthoring skill from Anthropic sets guidance for how Claude should conduct its document-writing workflow. On tone, Claude is to be direct and procedural, to explain rationale briefly when it affects user behavior, and to execute the approach without trying to "sell" it. On pace, quality comes before speed: stages are not rushed, and each iteration should make meaningful improvements. On context, Claude should proactively ask when context is missing on something mentioned, addressing gaps as they come up.